**Runbook: halt a workflow run that is doing the wrong work**

Use this when a Claude Managed Agents (beta) agent has started a workflow run, the background execution of a program it wrote to run many agents, and you want the work to end. Each of those agents works in its own session thread.

1. **Ask the agent to stop the run.** That is how a run's threads are stopped. Act on the run through the agent, not thread by thread.

2. **Watch for `workflow_run.status_ended`.** A run the agent stopped ends with `{"type": "stopped"}`. The same result has other causes, such as an archived session, and the event doesn't say which applied.

3. **Expect threads to be cut off.** When the server archives a thread that is still running or waiting on your client, it stops the thread first. Some threads may have been archived well before this, because archiving can happen as soon as a thread returns its result or the run finishes with it.

4. **Check what your tools did.** Your client answers a run's tool calls from the primary stream, and you can list, read, and stream the threads like any child thread. A run can create more than one thread for the same piece of work, so look for repeated calls, and make those tools safe to call twice.

5. **Get the program.** Wait until the run has ended and the session is `idle`. Then send a `user.message` that requests the workflow verbatim and rules out a new run:

```text
Print the workflow that you started the run with, word for word, in one code block. Do not start another run.
```